A deployment of MCP tunnels on Claude Platform (research preview) can fetch its own tunnel token and generate and register its own CA certificate, so you do not supply them by hand. It authenticates to the Tunnels API with short-lived API tokens minted from your identity provider, through Workload Identity Federation configured at tunnel creation. This method is called programmatic access, and it is recommended over the manual alternative.